**One Postgres question, two answers**

Asked "How do I host a Postgres database?" with no role assigned, Claude on Amazon Bedrock surveys several cloud providers along with self-hosting. The same question can instead produce an AWS-only reply about options like RDS, Aurora and EC2-based deployments, with setup steps specific to AWS and no competitors named. The difference comes from a two-sentence system prompt, passed through the `system` parameter of `converse`: "You are an AWS cloud support specialist. Your job is to answer user queries related to cloud hosting services on AWS."